A Claude Code routine token is the token that code sends to a `/v1/claude_code/routines/` URL. When auditing keys in a Claude Managed Agents (beta) sandbox, never test one, since a valid request starts a run. Its owner is the claude.ai organization that owns the routine. To learn that organization's ID, switch to it and read **Organization ID** in claude.ai > Settings > Account, or ask the person who owns the routine.